Suppose a Claude Platform workspace retains data and you want its traffic to stop being retained, but turning retention off isn't allowed. This happens once the workspace has a customer-managed encryption key (CMEK) attached. Set up a fresh workspace that doesn't retain data and shift the traffic over, because retention stays on in any workspace after a CMEK is attached.